"Prioritize Stateless-ness" is the first and most preferred of the three design principles in SEP-2575, the Model Context Protocol (MCP) proposal created on 2025-06-18. It says that, whenever possible, a request must be self-contained. Such a request provides all the information the server needs to process it and does not rely on state from previous requests. The condition "whenever possible" leaves room for the two lower-ranked principles, state references and last-resort statefulness.